A sailing school shuts down its back-office jobs every winter and switches off their credentials. In spring, the Claude activity report restarts and fails with `API key has been deactivated.`

The Compliance API returns this 401 `authentication_error` for a key that was either disabled or deleted, so the developer must find out which happened. A key that was merely disabled can be turned back on, and the place depends on its type:

- Compliance Access Key (`sk-ant-api01-...`): `claude.ai/admin-settings/api-access`, reached through **API** under **Organization settings**.
- Console Admin API key (`sk-ant-admin01-...`): the Admin keys page of the Claude Console, `platform.claude.com/keys/admin-keys`.

Where the parent organization is enrolled in Centralized Management, a key that works across all organizations is re-enabled by a parent organization owner at `admin.claude.com/api-keys`. Deletion is permanent: such a key cannot be restored, and the report needs a new one.